Raindrop provides agent monitoring and simulations, and Sentry is for debugging broken code and misbehaving agents. Anthropic lists both as partners that can receive OpenTelemetry traces of Claude requests. A trace from the Claude API or the Anthropic SDK is made of spans, each one a step such as a model request or a tool use, and it can be sent to these partners because they accept the OpenTelemetry Protocol (OTLP).